**Schema trouble or server trouble?**

Evidence about a failure in self-hosted Claude Managed Agents is split at one moment: the point when the servers start. Ahead of that point, the database schema gets changed, and anything that goes wrong there, such as a lock held by another transaction, is written to the migration log. Events after the schema change, once the servers take over, belong to a separate record called the server log. An operator on Kubernetes or Docker Compose chooses between the two by asking which side of that moment the problem falls on.